A real estate analytics product began with Claude running shell commands and editing report files. Now the developer wants the code Claude writes to call his listings-lookup tool in a loop, and he wants interpreter state to persist. His requests still use the first version he set up.

That version, `code_execution_20250825`, is the Claude API code execution tool's option for Bash commands and file operations, and it behaves the same way on every supported model. His new needs call for `code_execution_20260120` or later. That version adds programmatic tool calling, in which code running in the sandbox calls the request's other tools. It also adds REPL state persistence. In the Python SDK he changes the tool type:

```python
tools=[{"type": "code_execution_20260120", "name": "code_execution"}]
```

Neither addition is available on Claude Haiku 4.5, so this workflow needs a different supported model.